**I already generate conversation summaries in my own code. What's the most portable way to use them with message threads, and is another beta header involved?**

Send the summary as an ordinary message in a new create request, along with `system` and `tools`:

```json
"thread": {"type": "create"}
```

A message thread on the Claude API only grows by appending, so a summary can't be substituted for turns the thread already holds. Compacting always means starting a new thread from the summary and continuing from the new response `id`.

Your approach needs nothing beyond the `message-threads-2026-08-12` beta header that threads already require. It works on every model and every platform that supports threads.